**Q: I've run Zoom RTMS on meetings for a while with OAuth credentials. Moving to Video SDK sessions now. Do I reuse the same Client ID and Secret?**

No. According to the `zoom-rtms` skill in the partner-built Zoom plugin, Realtime Media Streams (RTMS) with the Video SDK uses your SDK Key and SDK Secret, "not OAuth Client ID/Secret". The app type changes too: at marketplace.zoom.us, go to Develop -> Build App and choose Video SDK App rather than the General App used for meetings and webinars. Then add the two session events:

- `session.rtms_started`
- `session.rtms_stopped`

These are the Video SDK counterparts of the `meeting.rtms_started` and `meeting.rtms_stopped` events that your General App subscribes to.